**Runbook steps for verifying a file-based Safety Case response**

*Q: I'm writing a runbook for reviewers who answer Safety Cases through the bucket instead of the API. What should the verification part say?*

Three steps cover it for Enterprise Frontier Safeguards (beta), using Amazon S3 paths in your Case bucket:

1. Write the response file, which reports your findings, to `review-responses/<case_id>.json`. In Google Cloud Storage, use `<organization ID>/review-responses/<case_id>.json`.
2. Allow a day, because Anthropic checks for responses on a schedule.
3. Read the Safety Case file under `review-cases/` and look for `status.type` equal to `closed` and `status.reason.type` equal to `responded`.

Add two branches. If the status is still `open` after a day, check the file against the validity rules and replace it. If `status.reason` is `null`, the Safety Cases API on Claude Platform always gives a reason.